**Decision Guide: What to Link and What You Get From the Website Redesign & Landing Page Design Plugin**

The Website Redesign & Landing Page Design plugin for Claude works from a link. Which link to give, and what comes back, depends on your situation. The cases below follow the plugin's marketplace listing and the description of website-redesign, one of the components it includes.

**You have a homepage and want it redone.** Link your own page. Making a new version of someone's homepage is one of the jobs that website-redesign names, and the result is a finished HTML page.

**You run an online shop.** A new version of an online shop is covered as well. If the shop is on Shopify, the listing says that you also get a section file, in addition to the HTML page. Shopify is the only platform for which the listing names this extra file.

**Your business needs a landing page.** A landing page for a business is among the kinds of work that the website-redesign description lists.

**You have no website yet.** The plugin can still be used. The listing's advice for this case is short: "No site yet? Link a page you like." That request fits the third kind of work in the website-redesign description, which is a website like one that the person links.